A paid Claude subscription is the condition for letting Claude act on websites through Anthropic's Chrome extension. Five plans qualify, namely Enterprise, Team, Ultra, Max, and Pro. The choice of model does not narrow access further, since every public Claude model can be used. The extension with this availability is Claude in Chrome, which runs from Chrome's side panel, Claude Code, or Claude Cowork.